**Q: If I tell the Claude for Manufacturing `data-consolidate` skill "Apply them all," that clears every mismatch in the dataset, right?**

No. The skill's rule is "A yes covers what was shown." Each mismatch class, meaning a category of keys that failed to join, is presented with its rule, its count and its example rows before anything is applied. "Apply them all" applies every class already shown in the conversation with those details, since the user has read each of them. A class not yet shown is presented and asked about first. Classes with no automatic fix, namely duplicate keys, orphans and genuine one-sided records, are never applied by any yes, because the skill treats them as questions that a yes does not answer.